An organization may hold an eligible Claude plan and still be unable to use Claude's tools for scientific research. Two groups are left out for now: certain Enterprise organizations, and organizations with a data and compliance configuration that isn't yet supported. These limits apply to Claude Science, which is a beta feature. The plan requirement for Claude Science is Pro, Max, Ultra, Team or Enterprise.